**From HTTP status to error code on `POST /v1/messages`**

A status other than 400 from the beta Claude Messages API narrows down what `error.details.error_code` may hold. With 429, one possible code is `contract_spend_limit_reached`. A 413 can be `request_body_too_large_after_decoding`, a 409 `skill_read_blocked_undecryptable`, and a 404 `thread_not_found`. Codes under 403 include `user_profile_not_billable`, `user_profile_billing_not_authorized`, `permission_not_held`, `organization_media_urls_disabled` and `linked_billing_required`. Status 402 goes with `linked_organization_spend_limit_reached` and `linked_organization_billing_unavailable`.